**Finding out what a role is permitted to do**

To see which permissions a particular role holds in an organization, send a GET request to the Claude API path that ends in `/permissions` under that role. The full path is `/v1/compliance/organizations/{org_uuid}/roles/{role_id}/permissions`, on the host `https://api.anthropic.com`. One call covers one role, since a single `role_id` sits in the path, and the reply is that role's list of permissions. The name of this compliance endpoint is List Compliance Role Permissions.